**How a model like Claude learns**

A person studying generative AI, the kind of artificial intelligence that creates new content, may ask how the underlying systems learn. For Claude and similar large language models (LLMs), the answer has two parts. One is called pre-training and the other is called fine-tuning. Those two terms together name the way LLMs like Claude do their learning.